# Design note: shape, depth, and variety for message bubbles

This note covers the visual options for message bubbles in the Claude Desktop app's Code tab. A Claude Code mod (a plugin with code) sets them through the `style` object it passes to `$.theme.set`, which needs Claude Code v2.1.329 or later in the Code tab. `UserMessage` styles your messages, and `AssistantMessage` styles each block of text in Claude's replies.

**Shape.** The available box properties are `backgroundColor`, `radius`, `borderColor`, `borderWidth`, `shadow`, `fill`, and padding, for instance `padding` or `paddingTop`. A `radius` list starts at the top left corner and continues to top right, bottom right, and bottom left. In `[18, 18, 4, 18]`, the `4` is the bottom right corner.

**Depth.** A `shadow` is an object with `x`, `y`, `blur`, and `color`. The `fill` property draws behind the text, either a gradient or a vector drawing.

**Tilt.** `rotate` leans a message by a number of degrees between `-3` and `3`. Only `UserMessage` and `AssistantMessage` accept it.

**Variety.** Either message key can hold a list of as many as four objects in place of a single one. Every message receives one of those objects and keeps it. The order isn't set, so a design shouldn't rely on two variants alternating.

This JavaScript style combines the options:

```javascript
const shadow = { x: 0, y: 2, blur: 8, color: 'rgba(0, 0, 0, 0.15)' }

const style = {
  UserMessage: [
    { backgroundColor: '#1d5fd1', color: '#ffffff', radius: [18, 18, 4, 18], padding: 12, rotate: -1 },
    { backgroundColor: '#1d5fd1', color: '#ffffff', radius: [18, 18, 4, 18], padding: 12, rotate: 1 },
  ],
  AssistantMessage: {
    fill: { gradient: { stops: ['#dbe8ff', '#c4d6f5'] } },
    color: '#1c1c1f',
    shadow,
    padding: 12,
  },
}
```